**Is the API for managing Claude in Slack generally available yet? I don't want to plan a rollout around something my org can't call.**

It isn't generally available. The Claude Tag API, which manages Claude's settings for Slack channels and workspaces, is in beta. Check two things before you plan around it. The first is your plan, because only Claude Enterprise organizations can use the API. The second is the beta header, whose value for this feature is:

```
experimental-claude-tag-2026-10-21
```

An organization on any other plan doesn't have access, whether or not its requests carry that header value.